The `fallbacks` field, which configures server-side fallback on the Claude API, follows an all-or-nothing rule inside a message thread (beta, header `message-threads-2026-08-12`). Either every request of the thread carries it, or no request does. That covers the create request that opens the thread as well as each continue request that follows it.